**Plain-language requests to an issue tracker**

To see which issues are assigned to them, a Claude Code user can ask "what are my assigned Linear issues?" Finding issues on a topic can be phrased as "search Linear for authentication issues", and recording a defect as "create a Linear issue for this bug". All three are example prompts from the marketplace listing of the Linear plugin, which works through ordinary requests to Claude about the user's Linear workspace.